"Keep the credential beside the identity" is a rule in the backend guide of Claude Commerce Agents, Anthropic's anthropics/commerce-agents repository. It means that whatever a backend needs in order to call the business's platform for the session's principal is held with the session and never given to the model. A per-customer token has two possible homes: a subclass of the session context, or a store that the host fills at sign-in and the backend looks up by customer id. A service credential goes into the backend's constructor.